**New cloud admin here. My predecessor gave Anthropic some access to our Google Cloud project to verify it, and left no notes on undoing that. Where should I look?**

Sign in to Anthropic's Verification Portal, open your linked accounts at https://portal.anthropic.com/linked-accounts, and go to that project's page. The removal steps appear there under **How to revoke**. The portal lists the project by its project number, so match on that.

The access in question is read-only, covering the project's basic details and its IAM policy, and you're free to remove it whenever you like. Know the cost first: a Google Cloud project or AWS account with revoked access can't be refreshed in the portal until someone grants the access again. Revoking also leaves the project linked.